Yusuke Kaji, General Manager of AI for Business at Rakuten, described how the autonomy of Claude Code, Anthropic's AI coding tool, multiplies engineering capacity. In Anthropic's case study on Rakuten he explained: "You can have five tasks running in parallel by delegating four to Claude Code while focusing on the remaining one." The case study says this autonomy has started to multiply capacity across Rakuten.